Priya, a product designer at a travel booking company, has sketched a new way to narrow down hotel results. In her last review, a colleague pointed out that two other screens already did the same job, and she wants to avoid a repeat.

What fits is a pattern consistency audit in Claude Cowork, a design use case estimated at about 10 minutes. In the audit, Claude finds every existing surface of the product that already solves the design problem, before the designer proposes a new pattern, and recommends which pattern to reuse. Priya points Claude at a working folder of her design-system files, adds connectors for Figma and GitHub, and asks Claude to list each similar surface and tell her which pattern to reuse and why. She runs it before she proposes anything new.